One extra line is the whole difference between an uncached Claude API request and a request that asks for caching in TypeScript. The string passed as `system` is left untouched, since the cache setting attaches to the request object and not to any block. In the call to `claude-opus-5-6` below, the added line is the top-level `cache_control`, and the technique is automatic caching, which caches the last cacheable block.

```typescript
const response = await client.messages.create({
  model: "claude-opus-5-6",
  max_tokens: 16000,
  cache_control: { type: "ephemeral" }, // the added line
  system: "You are an expert on this large document...",
  messages: [{ role: "user", content: "Summarize the key points" }],
});
```